# Annotated timeline: four changes during one Claude API chat

A customer-service agent runs on a model with preserved thinking, uses prompt caching, and sends earlier thinking blocks back with each request. The application makes four changes as the chat proceeds. The cache order to keep in mind is `tools` → `system` → `messages`.

**Turn 3: the app changes `tool_choice`.** Only the messages cache is invalidated, and thinking blocks stay valid. Since the app knew this setting would vary, a cache breakpoint placed before the variation point is worth considering. In Java and PHP the parameter is `toolChoice`; in C# and Go it is `ToolChoice`.

**Turn 5: the app adds the web search tool.** Toggling web search, like toggling citations, invalidates the system and messages caches. Adding the tool is also an edit to the tools, so the thinking blocks after the edit are invalidated, and the request can fail with a 400 error when it includes them.

**Turn 7: the app adds a property to a tool's `input_schema`.** This is the widest invalidation: tools, system and messages caches all go, because tools come first. The 400 risk from turn 5 applies again.

**Turn 9: the app rewrites the system prompt to request shorter replies.** Editing the system prompt, or any earlier message, invalidates the thinking blocks that follow, with the same possible 400 error.

Turns 5, 7 and 9 share one fix for the error: change tools or instructions by appending a message to the conversation.